The Compliance API should remain on for Enterprise Frontier Safeguards (beta) on platforms that have the Safety Cases API, even when you use only files. Turning it off has effects that include these two. A workspace without a Case bucket, the bucket in your cloud account where Anthropic writes readable Safety Cases and Transcripts, gets no Safety Cases while it is off. On Claude Platform, requests sent during that period have no Transcript, either in the Case bucket or through the Safety Cases API.